Out of curiosity during a cleanup, Felix, a site reliability engineer at a travel startup, tries to see through Terraform where a Claude workspace's retained data goes. The attribute he expects is not being read at all.

The attribute is `inference_data_privacy` on the `anthropic_beta_workspace` data source in the Anthropic Terraform provider (public beta). It describes where the Workspace's retained inference data and transcript copies go, and whether Anthropic's human review applies. Terraform reads it only if `efs-2026-10-01` is put in `betas`, the list of values sent in the `anthropic-beta` header. Felix had left that out, so he adds it:

```hcl
data "anthropic_beta_workspace" "bookings" {
  workspace_id = var.workspace_id
  betas        = ["efs-2026-10-01"]
}
```

With that value present, Terraform reads the attribute.